**No Workload Identity Federation here. Can I still set up an MCP tunnel on Claude Platform?**

Yes, through manual credential provisioning, also called the manual flow. No setup component runs in this mode, so you perform the steps yourself:

1. Copy the tunnel token from the Claude Console.
2. Generate a certificate authority (CA) and a server certificate, for example with `openssl`.
3. Register the CA in the Console.
4. Supply the token and the certificate as secrets to the tunnel stack, the proxy and cloudflared containers in your network.

The token authenticates cloudflared's outbound connection, and the proxy presents the certificate in its TLS handshake with Anthropic's back end. MCP tunnels are in research preview.